A user who has not yet configured a litigation-legal practice profile, so that `CLAUDE.md` still shows `[PLACEHOLDER]` markers, can spend about 2 minutes on `/litigation-legal:cold-start-interview` or ask for a chart right away by saying "provisional". The second route assumes a lawyer role, middle risk appetite, US jurisdiction and no practice-level playbook, and relies on the pleadings and the elements of the claims as pleaded. Every row and the reviewer note carry `[PROVISIONAL]`, and a closing message suggests running the interview. Anthropic's claude-for-legal repository calls this the provisional mode of its `/claim-chart` skill.